Code that reads restrictions and bans from a Claude API user profile might meet a value it has never seen, since Anthropic can introduce new ones. Handle an unknown overall status as `restricted`; that rule is for `enforcement_status`. Within each entry of `enforcement_actions`, read an unknown `type` as `restriction`, an unknown `reason` as `unspecified`, and an unknown `action` as `null`.